**Specification: a four-state compaction controller**

This controller governs on-demand compaction (Claude API, beta `compact-2026-09-04`) for an inventory agent that uses tools. The feature returns a signed `compaction` block summarizing the messages of an earlier request.

**IDLE.** Turns run normally. When the harness decides to compact, it moves to WAITING if a tool call is outstanding and to RUNNING otherwise.

**WAITING.** The final assistant turn has asked for a tool result that has not been sent. A compaction request in this condition is rejected by the API, so the controller holds until the results have gone out.

**RUNNING.** The controller sends the chosen request's `messages` again with the `compaction` field added. It copies the model, `system`, `tools` and `thinking` settings from the conversation and sets `max_tokens` high enough to hold a summary. User traffic is not paused: new turns use the full history, and messages already sent are read-only.

Exits from RUNNING:

- A block arrives: go to COMPACTED.
- `max_tokens` (summary cut off): resend with more output room.
- `model_context_window_exceeded` (summarization prompt did not fit): resend with fewer messages, again matching a request already sent.
- `refusal`, `tool_use` or `end_turn` (no text): this controller returns to IDLE and continues without a summary. It may take the same exit after either of the two reasons above.

**COMPACTED.** Requests now include the block and the beta header.

**Invariant.** `output_config.task_budget.remaining` never appears on the compaction request sent in RUNNING or on any request sent in COMPACTED. The API answers 400 in both places.